**Q: The error from Claude Sonnet 5.5 suggests something called `between_tools`. Are there catches before I swap it in for `disabled`?**

There are three. Claude Sonnet 5.5 rejects `thinking: {type: "disabled"}` with a 400 that begins `To turn thinking off on this model, send "thinking": {"type": "between_tools"} ...`, and following that advice works under these conditions:

1. Effort must be `high` or below.
2. The `thinking` object carries no other field.
3. There is no per-message effort change.

The relevant request fields then look like this:

```json
"thinking": {"type": "between_tools"},
"output_config": {"effort": "medium"}
```

If those limits don't suit your application, the other fix is to leave thinking on and run Claude Sonnet 5.5 at a lower effort.